**Parallel code review with a Claude Code agent team**

A parallel code review assigns each teammate in a Claude Code agent team (experimental, enabled with `CLAUDE_CODE_EXPERIMENTAL_AGENT_TEAMS=1`) a distinct lens on the same PR so they don't overlap:

```text
Spawn three teammates to review PR #142:
- One focused on security implications
- One checking performance impact
- One validating test coverage
Have them each review and report findings.
```

The split counters a single reviewer's tendency to gravitate toward one type of issue at a time. After all three finish, the lead session synthesizes their findings.